Three descriptions fit a veterinary booking company at once: it sells Claude-powered features to clinics, it reaches Claude through a cloud provider, and it has an Anthropic account team. Its developer can't tell which rule governs Claude Opus 5.6 under legacy zero data retention (Legacy ZDR).

The cases are read in order, and the first match applies:

1. A platform that offers Claude to its own customers
2. An organization using Claude through a cloud provider
3. An organization with an Anthropic account team
4. An organization with no account team

This company stops at case 1. It asks its account team to confirm eligibility and accepts the Platform Zero Data Retention terms, unless earlier terms cover the model or the team confirms it has only non-promptable offerings.

Requests using Enterprise Frontier Safeguards and apps using App Attest are outside these rules. Eligibility might not extend to Cyber Verification Program requests.